At a language-tutoring startup, a backend engineer is asked by the iPhone team where the credential for entering a video lesson is obtained in the app's flow and where it ends up.

The Zoom plugin for Claude, in the repository anthropics/knowledge-work-plugins, answers this in its iOS Session Join Pattern for the Zoom Video SDK. Fetching the token is the very first step of the Swift join function, ahead of SDK initialization:

```swift
let token = try await tokenClient.fetchVideoToken(sessionName: sessionName, userName: userName)
```

The call is awaited and can throw, and it receives the session name and the user name. Later in the function, the same two values and the token are passed to `videoSDK.joinSession(sessionName:userName:token:)`:

```swift
try videoSDK.joinSession(
  sessionName: sessionName,
  userName: userName,
  token: token
)
```

The token has to come first because the join call takes it as an argument.